A translation agency's developer built a glossary-enforcement procedure while working only with Claude Opus. The agency also sends short jobs to Claude Haiku and mid-sized ones to Claude Sonnet. She plans to switch the procedure on for all three, assuming that identical instructions give identical results.

Her procedure is an Agent Skill, a directory of instructions and resources with `SKILL.md` at its center. The assumption is unsafe because Skill effectiveness varies by model. Enterprises are advised to require testing across the models the organization uses, whether Haiku, Sonnet or Opus.

The agency uses all three, so the glossary Skill's evaluation suite runs three times, once on each model in service. That means the same 3–5 representative queries, including should-trigger, should-not-trigger and ambiguous cases. A pass on Opus alone does not meet the requirement.